**Q: Control says "Check manually" in Claude Enterprise security center. Bug?**

That label is expected behavior. It appears when the setting behind a security control is managed outside Claude's admin settings, so the security center can't read it. Examples include a setting in your device management tool or in Claude Code managed settings.

Since the page can't check the value itself, you can attest to the control instead, which means recording its current state yourself. The security center shows who attested and when, and it labels controls confirmed manually separately from results that Claude checks automatically.